A plain `while true` loop that keeps handing the same prompt file to an AI agent lets the agent refine its output pass after pass until the job is complete. Geoffrey Huntley summed up this idea as "Ralph is a Bash loop." The name comes from Ralph Wiggum, the character in The Simpsons, by way of the Ralph Wiggum coding technique, and the philosophy is to persist with iteration despite setbacks. In the README of Anthropic's Claude Code plugin, this methodology of continuous agent loops is called Ralph Loop.